To scale down the servers of a self-hosted Claude Managed Agents installation on Kubernetes during a database restore, you first need the name of their Deployment. A label query finds it, and an empty result is a cue to verify which cluster `kubectl` is talking to. The query looks for `anthropic.com/role=server` and stores the answer in `$server`:

```bash
server=$(kubectl -n cma-server get deployment -l anthropic.com/role=server -o jsonpath='{.items[*].metadata.name}')
echo "$server"
```